**Why a policy file with no mode line is enforced**

A Claude Approvals policy that says nothing about its mode can block GitHub merges, and Claude may approve pull requests wherever its rules allow. That happens because enforcement is the default. To preview decisions instead, with no approvals from Claude and a check that normally counts as passing, the file `.claude/approvals.yml` needs this line:

```yaml
mode: observe
```

The setting behind both behaviors is the `mode` key, whose only values are `observe` and `enforce`.